**Q: Bedrock in AWS GovCloud, no base URL set in the Enterprise Admin Console. Which hosts must developers' terminals reach for Claude Code?**

With **Bedrock base URL** left empty, Claude Code in the terminal needs the FIPS endpoints, which are the ones Claude Desktop uses:

```
bedrock-runtime-fips.<region>.amazonaws.com
bedrock-fips.<region>.amazonaws.com
```

Claude Code versions before 2.1.336 use a different pair:

```
bedrock-runtime.<region>.amazonaws.com
bedrock.<region>.amazonaws.com
```

Allow both sets of hosts while developers update, so that terminals on older and newer versions can each reach Amazon Bedrock. This check applies when your console connection is Amazon Bedrock in AWS GovCloud and no base URL has been entered on the **Connection** page.